In 2023, 20% of general counsel reported that their teams used generative AI. That share stood at 44% in the year before the 2026 survey, and it then reached 87%. These three figures come from the 2026 General Counsel Report by FTI Consulting and Relativity, which Anthropic quoted when it wrote about deploying Claude across the legal industry in May 2026.